Marta, a technical writer, wants her Claude Code add-on to show three things: a red warning she words herself, release notes that already contain headings and bullets, and a web address for further reading.

A Claude Code mod has three elements that put words on screen, one for each need. `Text` is for words the mod styles itself, `Markdown` is for content that is already formatted, and `Link` is for a URL. In JavaScript:

```javascript
Text({ color: 'red', children: ['Read before upgrading'] })
Markdown({ text: '## Release notes\n\n- Faster start\n- Fewer prompts' })
Link({ href: 'https://code.claude.com/docs', label: 'Claude Code docs' })
```

`Markdown` takes its content in `text`, not in `children`. The terminal draws a `Link` as its label followed by the URL as text, and whether a click opens it depends on the user's terminal.